**Q: We point Claude Science at our own conda mirror. How do I tell from the Compliance API whether someone changed or removed it?**

Watch for the update type `claude_science_package_mirror_conda_channel_changed` in the `updates` array of `ClaudeOrganizationSettingsUpdated` activities from `GET /v1/compliance/activities`. It records a change to the organization's Claude Science package mirror setting for the conda channel. The `previous_value` and `current_value` fields are strings holding the HTTPS URL of the conda channel mirror before and after the change. Null means that no mirror is set.

```json
{
  "type": "claude_science_package_mirror_conda_channel_changed",
  "previous_value": "https://mirror.example.com/conda",
  "current_value": null
}
```

This entry shows a removal, because a URL was replaced by null. A null `previous_value` followed by a URL shows a mirror being set where there was none, and two different URLs show a replacement.